**Worked example: a Java console program that shows Claude's reply as it is written**

A small command-line tool asks `claude-opus-5-6` for a limerick through the Anthropic Java SDK. The words should appear on screen while they are generated, and the program also wants the finished message afterwards. The code assumes that `client` is an SDK client that already exists.

```java
import com.anthropic.core.http.StreamResponse;
import com.anthropic.helpers.MessageAccumulator;
import com.anthropic.models.messages.Message;
import com.anthropic.models.messages.RawMessageStreamEvent;

MessageCreateParams params = MessageCreateParams.builder()
    .model("claude-opus-5-6")
    .maxTokens(64000L)
    .addUserMessage("Write a limerick about a lighthouse")
    .build();

MessageAccumulator accumulator = MessageAccumulator.create();
try (StreamResponse<RawMessageStreamEvent> streamResponse = client.messages().createStreaming(params)) {
    streamResponse.stream()
        .peek(accumulator::accumulate)
        .flatMap(event -> event.contentBlockDelta().stream())
        .flatMap(deltaEvent -> deltaEvent.delta().text().stream())
        .forEach(textDelta -> System.out.print(textDelta.text()));
}
Message message = accumulator.message();
```

The four imports come from three packages: `StreamResponse` from `com.anthropic.core.http`, `MessageAccumulator` from `com.anthropic.helpers`, and both `Message` and `RawMessageStreamEvent` from `com.anthropic.models.messages`.

The builder names the model, sets the token limit as the `long` value `64000L`, and adds one user turn. Handing that `MessageCreateParams` object to `client.messages().createStreaming(params)` returns a `StreamResponse<RawMessageStreamEvent>`, which the program opens in a try-with-resources block and reads through `streamResponse.stream()`.

A delta is one increment of the reply. The first `flatMap` keeps the events that carry a content block delta, the second keeps the deltas that hold text, and `forEach` prints each piece with `textDelta.text()`.

Nowhere does the program collect the printed pieces into a string. That work belongs to `MessageAccumulator`, which sees every event through `peek` and assembles the content, tool calls, stop reason and usage into one `Message`. The final call, `accumulator.message()`, throws unless the stream was read to its end, and here `forEach` has consumed all of it.